Effort is the parameter that controls thinking depth on Claude Opus 5.6 (`claude-opus-5-6`). The model uses adaptive thinking, in which it decides how much to think, and that mode is always on. What a developer sets is therefore the depth of the thinking, not whether it happens. On the Claude API, the effort parameter's default for Claude Opus 5.6 is `medium`.